**Writing the branching logic for Claude's request on our connector's authorize route. What order should the conditions go in?**

Evaluate three cases and stop at the first one that fits:

1. **Logged in to your product:** go to your permission screen, the page where the person allows an OAuth client to access their account. You may choose to treat the person as logged out instead.
2. **`idp_hint=claude` is present:** send your sign-in request to `auth.claude.com` immediately or show the optional Continue with Claude page first, acting on the parameter only once per saved request.
3. **Neither applies:** show your login page.

An existing login therefore comes ahead of the hint. Signing in with Claude is a Beta Service whose parameters and behavior can change.